**Can I make Claude Code refuse to launch if the sandbox can't be set up on someone's machine?**

Yes. Set `failIfUnavailable` to `true` inside the `sandbox` object, next to the key that turns the sandbox on. An administrator could deploy this in `managed-settings.json`:

```json
{
  "sandbox": {
    "enabled": true,
    "failIfUnavailable": true
  }
}
```

When the sandbox fails its startup check, Claude Code then doesn't start at all. There is one exception to plan for: in an Anthropic-hosted environment, the key doesn't stop Claude Code from starting. Remember that `failIfUnavailable` is nested under `sandbox`; it isn't a top-level setting.